An explicit choice of credential beats the environment in version 13 of the Anthropic C# SDK for the Claude API. Once code supplies one credential to the client, no credential variable is consulted and no on-disk profile is read. A developer who wants a particular profile's credentials on a machine that also exports `ANTHROPIC_API_KEY` or `ANTHROPIC_AUTH_TOKEN` gets the same treatment: those variables no longer displace the profile requested by calling `AnthropicCredentials.Resolve(profile: "name")`.